**Q: If I design a template in HTML with the PandaDoc plugin for Claude, I figure it gets created right away and any conversion problems are mine to clean up later. Correct?**

No, the order runs the other way. The `pandadoc-html-design` skill in the PandaDoc plugin, as described in its Claude marketplace listing, designs a PandaDoc document or template as HTML and checks that the HTML converts into editable content. It fixes every error and every warning that the check returns. Creation of the document or template comes after that cleanup. Warnings are included in the fixing step, not only errors, and the skill applies to both single documents and templates.